**I was browsing the Claude marketplace and came across something called Lorikeet. I've never heard of it. What does it actually do?**

According to its Claude marketplace listing, Lorikeet is a platform that complex and regulated businesses use to provide their customers with a "universal concierge". The concierge is delivered by AI agents, and those agents work across three channels: voice, chat and email. So the business is the one that uses the Lorikeet platform, and the business's customers are the people whom the agents serve. The listing's tagline states the same idea in a single line: "A universal concierge for complex businesses".